Your Anthropic account team handles requests for access to self-hosted Claude Managed Agents, so contact them if you want to use it. There is a second case: you may belong to a Claude Console organization that already has access. If so, sign in to the Claude Console at https://platform.claude.com and switch to that organization.